# Worked example: which machines reach the `down` line

Suppose a plant runs the morning-plant-pulse skill from Anthropic's Claude for Manufacturing plugin. Its engine, `pulse_compute.py`, writes a `down` line in `pulse_model.json` for machines that are down but are not on the wording-based lockout list. None of the hypothetical machines below has a record with lockout wording such as *seized*.

**Press A** has an open stop in the newest export and reported good output three days later. It remains listed, since an open stop holds until good output arrives 7 or more days later.

**Lathe B** has an open repair order in the newest export and also reported good output three days later. That order no longer lists it, because a repair order holds only until good output two or more days later. With no output rows at all, the order would have held it for 30 days.

**Mill C** had a 90-minute stop four days ago and has made nothing since, while other machines have produced. It is listed. The same rule covers an older stop with no end and an open diagnosis in the last 7 days. Had Mill C no output rows, only last night's records would count.

**Saw D** had last night's final stop, two hours long, on that machine alone, with a readable end time. The engine counts the stop as open, because some systems close every stop when a shift ends.

**Grinders E and F** share a stop whose end is two years ahead. An end more than a year ahead makes a stop open even when machines share it.